# Questions about what reaches Anthropic and what it keeps: self-hosted Agent Proxy

Claude Code's self-hosted Agent Proxy runs in your network and sits between sessions and the hosts they call.

**Does Anthropic keep records of requests through the proxy?**
It can keep network events, on a best-effort basis, for sessions in Claude Tag and for the sessions and Claude Tag routines they start.

**Do those events contain bodies?**
For GitHub traffic that the proxy relays to Anthropic, which happens in sessions that use Anthropic-managed git, an event includes up to the first 4 KB of the request body and of the response body.

**Will my organization's data export list these events?**
Not necessarily. The export can leave out network events and Agent Proxy key details. That includes an organization that used the proxy earlier and has since moved to customer-managed encryption keys (CMEK).

**Can a request be kept from Anthropic altogether?**
A request hook can do that for hosts other than `api.anthropic.com`. If the hook blocks a request or answers it itself, the request isn't sent to Anthropic. The hook's return value can show up in the session's transcript, and the command Claude wrote to make the request still reaches Anthropic, like everything else Claude writes in the session.

**Can a secret from the proxy's secrets file end up at Anthropic?**
In three cases, which also apply to a Google Cloud ID token the proxy creates: the entry's `allowed_hosts` includes an Anthropic host, a service repeats the value in a response to the session, or a call using the proxy's cloud identity returns it to the session. What a session reads can reach Anthropic, such as through its transcript.